A coffee roaster's sourcing manager has moved a long-running claude.ai project to the newer style, where everything happens in one continuing conversation. The developer needs an identifier so that spend keeps landing on the sourcing budget.

That style is the new projects experience. A classic project upgraded to it yields an upgraded project with its own ID, and new work runs there, so the stored `claude_proj_` ID isn't where new work happens. The new ID starts with `chan_`. Anyone able to open the project can read it from the claude.ai URL: it follows `/project/` and ends before any question mark.

```python
project_id = url.split("/project/")[1].split("?")[0]
```

The developer passes that ID when setting project tags, the labels that reports group Claude Enterprise cost by. This URL method doesn't work for classic projects. The Admin API for project tags is in beta for eligible Claude Enterprise organizations.